**If I enable the Files API on a self-hosted Claude Managed Agents server, do file contents end up in my database?**

They don't. With the Files API turned on, the server splits each file's data between two places:

| Location | What it holds |
| --- | --- |
| Your file store | The contents of the file |
| Your database | The file's name, size, and owner |

The file store is either a bucket or a directory. A copy of the database alone therefore tells you what a file was called, how large it was, and who owned it, while the actual contents sit in the bucket or directory.